A pilot can spark ideas outside its own team: marketing that sees merchandising succeed with demand forecasting may begin imagining campaign performance prediction and trend analysis. To speed that transfer of insight, Anthropic advises designing pilots that reveal wider possibilities and creating structured cross-functional learning. Sessions should feature live demonstrations, before-and-after comparisons of productivity or conversion metrics, and open discussion of brand consistency, customer privacy and quality control. Anthropic's Enterprise AI Transformation Guide for Retail gives a monthly "AI Showcase," where pilot teams present their projects, as its example.